Marta, a security engineer at a publisher on Claude Enterprise, is writing a job that fetches the record of one plugin, and she has to tell the IT team which kind of key to issue her.

The Get Plugin endpoint of the Claude API's Plugins API, `GET /v1/organizations/plugins/{plugin_id}`, accepts two kinds of credential. The first is an Admin API key, which must carry either the `read:plugins` scope or the `read:org_audit` scope. The second is a Compliance Access Key with the `read:compliance_org_data` scope.

The second option has a condition: `read:compliance_org_data` is accepted only while the Compliance API is enabled. If Marta's organization does not have the Compliance API turned on, she should ask for an Admin API key with `read:plugins` or `read:org_audit`. The Plugins API itself is limited to Claude Enterprise organizations without HIPAA readiness enabled.